`agent_with_overrides` is the Claude Managed Agents selector behind the model picker in the road trip planner quickstart (anthropics/claude-quickstarts). Each org has a gate for it, and a closed gate rejects the selector as an unknown agent shape. Picking a model then fails with a 400 reading "Agent must be a non-empty Agent ID or agent_reference", or the older "Extra inputs are not permitted". The quickstart says to use the default model until the org is enrolled in the update.